Just before a power cut took down the greenhouse controller, a grower agreed to let the agent open the roof vents. When the TypeScript service comes back up, the developer would rather not ask her the same question twice, and would also like a separate mobile app to be able to give consent.

The reference custom tool loop for Claude Managed Agents supports both cases, on `@anthropic-ai/sdk` 1.19.0 or later. It tracks calls from the session's events and treats the first processed `user.tool_confirmation` for a call as the verdict. That event may come from another client or from an earlier run of the same process. If the grower's `allow` was processed before the outage, it still counts after the restart.

Scripts can take the same route. One that holds an API key, a Claude API access token or a self-hosted worker's cloud credentials can approve itself, so keep such credentials away from scripts.